**Amazon Bedrock: a 400 in place of a stop reason**

Amazon Bedrock turns a Claude schema enforcement failure into an error. Where the Claude API gives models later than Claude 5.5 the stop reason `schema_enforcement_failed` with status 200, a non-streaming Bedrock request returns 400. For JSON outputs, that error says "the response could not be completed to match the schema." A streaming Bedrock request ends with an error, which might not state the reason.